**Q: Our Claude in Slack spending went up. Can I tell whether people were asking it things or it was acting on its own?**

Add `group_by[]=claude_tag_category` to `GET /v1/organizations/analytics/cost_report`, the legacy cost report for Claude Enterprise organizations (`read:analytics` scope; new integrations use `GET /v1/organizations/analytics/cost`). Claude in Slack is called Claude Tag, and `claude_tag_category` gives its spend category:

- `engaged`: a person addressed Claude in a channel or thread.
- `proactive`: Claude responded without being addressed.
- `scheduled`: a scheduled routine ran.
- `monitoring`: Claude watched a channel it was asked to monitor.
- `dm`: direct messages with Claude.

The field is populated only with that grouping and is null for usage that is not Claude Tag. New categories may be added over time.